**Q: I script everything in GCP. I can create the OAuth client for the Claude Office add-in's Vertex AI path with `gcloud`, can't I?**

No. The `claude-for-msft-365-install` setup wizard states that no `gcloud` command exists for this, so you create the client in the Google Cloud console. Open `https://console.cloud.google.com/apis/credentials?project=<PROJECT_ID>`, choose Create Credentials → OAuth client ID, and enter:

- Application type: Web application
- Name: `Claude for Office`
- Authorized redirect URI: `https://pivot.claude.ai/auth/callback`

Click Create, then copy the Client ID and Client Secret. Enabling the Vertex API, on the other hand, is done from the command line:

```bash
gcloud services enable aiplatform.googleapis.com --project=<PROJECT_ID>
```